**Which endings should a stream handler expect after a cut-off call?**

A handler that only watches for errors will miss some cases. When Claude API streaming delivers part of a call to a tool marked `strict: true` and that call never completes, the stream may indeed close with an `error` event. It may also close with a stop reason: either an early one such as `max_tokens`, or `stop_reason: "schema_enforcement_failed"`. Cover all three, and execute no call from that response.